**`runner._params["messages"]`**

`runner._params["messages"]` holds the conversation history of a tool runner in the Anthropic Python SDK, meaning the object returned by the beta method `client.beta.messages.tool_runner(...)`. In the Claude Cookbook compaction tutorial of November 24, 2025, the expression is wrapped in `list(...)` inside the iteration loop, and the length of the resulting list is printed to show how many messages the history contains on each turn.

```python
for message in runner:
    messages_list = list(runner._params["messages"])
    print(len(messages_list))
```